**Q: Can I reach straight for `--force` whenever `ant apply` balks at an unedited Managed Agents deployment?**

No. Run `ant --version` first, because the Anthropic CLI has two causes for this refusal.

Before 2.18.0, some versions read the `async_tools` field in the deployment's response as an edit. Updating to 2.18.0 or later fixes that.

From 2.18.0, `ant apply` refuses a deployment that was paused or unpaused since its last apply, even when the server paused it after a failed run. This case does need `--force`, but each time, check first that nobody made other changes to the resources. A coding agent has the user do that check and adds the flag only once the user says to go ahead.